Missing the first events of an agent's work in Claude Managed Agents can come down to timing. A session's SSE (server-sent events) stream does not deliver events that took place before it was opened, so any gap between sending a message and connecting leaves those events off the stream. Reversing the order closes the gap. With the Java SDK's beta API, that means calling `client.beta().sessions().events().streamStreaming(session.id())` ahead of `client.beta().sessions().events().send(...)`. This ordering, with the stream opened before the user message goes out, is called stream-first.